**Managing Claude Code plugins without opening a session**

No session is needed to add, remove, or toggle a Claude Code plugin, since the settings behind the `/plugin` panel can also be changed from your shell. Adding and removing, done with `claude plugin install` and `claude plugin uninstall`, default to user scope. Toggling, done with `claude plugin enable` and `claude plugin disable`, defaults to the most specific scope that already has the plugin in its settings. To target one scope yourself, pass `--scope` to any of the four.